The organization default model is a Claude Enterprise plan feature that decides what the Default option resolves to for Claude Code members. Organization admins set it in the claude.ai admin console, either for the whole organization or separately for a custom role. It requires Claude Code v2.1.196 or later, and it reaches only sessions that are authenticated with the Anthropic API.